**Connecting Claude Code to an issue tracker**

A developer whose team records its work in Linear's issue tracking platform, and who wants Claude Code connected to that platform, can use a dedicated integration from the Claude plugin marketplace. That integration is called the Linear plugin. Its marketplace page, found at claude.com/marketplace/plugins/linear, presents it as a Linear issue tracking integration that joins the tracker to Claude Code.